A Claude Code session is running, the organization's provided MCP servers are absent, and `/status` says they are withheld. This means the confirmation of server-managed settings failed for that session. On a machine with cached settings, Claude Code waits for the server to confirm them before loading MCP servers, and it holds back the cached list of provided servers until then. The behavior belongs to the `managedMcpServers` key (v2.1.259 or later) when server-managed settings deliver it; with gateway sign-in, the policy is loaded before the session starts.